A concert-ticketing concierge on `claude-opus-5-5` sorts Claude API failures by their type and code, and its style guide forbids comparing error strings. Now it must single out one failure, the 400 raised when content before a thinking block has changed.

For this preserved thinking error, type and code can't do the job. Every 400 error has the type `invalid_request_error`, and this one has no `error.details.error_code`. Code has to recognize it by its `message` field, which makes it the exception to the general advice against matching an error's text.

Match one phrase only, as this Python helper does with the `message` string:

```python
def is_bound_elsewhere(message: str) -> bool:
    return "The block is bound to a different conversation" in message
```

The rest of the message can change, including the sentence naming what differs, so leave it out of the comparison.